Every Monday a neuroscience group leader retypes a description of his lab's project into a chat, skims journal alerts by hand, and wonders whether the latest model release matters to him. The Claude Academy course AI Fluency for Scientists (beta) has learners build three things that replace those routines. The first is a workspace where Claude already knows his research, so he stops explaining it. The second is an agent that finds the new papers in his field and reports to him every week. The third is a five-task benchmark, a small personal test set that shows whether a new model is better at his work. The course is aimed at working life scientists and needs no AI experience.